**Default restriction for unconfigured tools**

**Default restriction for unconfigured tools** is a connector setting in **Organization settings > Connectors** that restricts a connector's MCP (Model Context Protocol) skills and its unconfigured tools together in Claude Code. With **Restrict to Always ask**, Claude needs approval each time it loads a skill. With **Restrict to Blocked**, no skill loads, including typed commands. Per-tool controls don't apply to skills.